A team that wants every new bug report looked at, with nobody tagging Claude each time, can set this up with a single instruction message. Claude then attempts to reproduce each report as it arrives, and the result it posts is a draft pull request or a description of its attempts. In Claude Tag this is standing work, and it depends on Respond automatically being turned on for the channel.